The Financial Tear Sheet Generator is the `tear-sheet` skill in the partner-built S&P Global plugin, published in Anthropic's anthropics/financial-services GitHub repository. It produces company tear sheets, which are short one-to-two page company summaries, tailored to a chosen audience. The skill pulls live S&P Capital IQ data through the Kensho LLM-ready API MCP server and lays the result out as a professional Word document.